**Q: An artifact I made in Claude Cowork in July 2026 won't work on my phone, but last week's does. Bug?**

It isn't a bug, because the two are different kinds of artifact, and the cutoff date is August 19, 2026. Anything from July 2026 is a live artifact, the older kind created before that date. Live artifacts in Claude Cowork work only on desktop, not on the web or mobile. Artifacts created on August 19, 2026 or later work on all three: desktop, web, and mobile. To use your July live artifact, open it in Claude Desktop. The newer one works on your phone and at claude.ai as well.